Claude Code cloud sessions is a capability in Claude Enterprise custom roles that lets members run Claude Code sessions in the cloud. Two other features depend on it. When the capability is off, users also can't use Claude Code remote control, which controls sessions running on their own computer, and they can't start fixes in Claude Security.